Halfway through relabeling a museum's catalog of several hundred insect specimens, the agent writes a tidy summary of the remaining drawers and asks whether it should keep going. The developer's script treats the finished turn as a finished job and shuts down. The agent runs Claude Fable 5.2 at `low` effort to save money.

This is a known behavior of Claude Fable 5.2 and appears without any code change. During long tasks with many steps, the model sometimes closes its turn early. It may list what is left, offer to continue, or halt at an ordinary obstacle. It happens more frequently at `low` and `medium` effort, the setting that governs thinking depth; the API default is `high`. The developer should check for unfinished work instead of equating a turn's end with completion, and reconsider the effort level for this job.